**Q: I'd love an npm script that has Claude Code check my branch for typos. Some teammates are on Windows. What would that look like?**

Wrap a non-interactive `claude -p` call in `package.json`, which turns Claude into a project-specific linter or reviewer:

```json
{
  "scripts": {
    "lint:claude": "git diff main | claude -p \"you are a typo linter. for each typo in this diff, report filename:line on one line and the issue on the next. return nothing else.\""
  }
}
```

Start it with `npm run lint:claude`. The diff against `main` arrives through the pipe, so Claude needs no Bash permission to read it. The escaped double quotes around the prompt keep the script portable to Windows. Piped stdin has a 10MB cap, which applies to the diff.